Of the two errors possible on a doubtful privilege call, only one can be undone. Marking too much as privileged gets fixed when the attorney reviews the log, so it works like a two-way door. Marking too little waives the privilege, a one-way door. Choosing the mistake that can be recovered from is the justification for leaving uncertain designations in place, and it is the reasoning that Anthropic's privilege-log-review skill gives Claude in the litigation-legal plugin of the claude-for-legal repository.